**The Academy enrollments call gave me an empty `data`. What would a populated one hold?**

An empty `data` array from this Admin API endpoint means that no Claude Academy enrollments count toward your organization. The response has `data` and `next_page`, and each item in `data` is one member's record in one course:

```json
{
  "type": "academy_enrollment",
  "id": "acen_01HXYZABCDEFGH",
  "actor": {
    "type": "user_actor",
    "user_id": "user_01J3K4L5M6N7P8",
    "email_address": "sam@example.com"
  },
  "course_id": "acco_tk9do23ky8ac",
  "course_title": "Claude Code 101",
  "status": {
    "type": "completed",
    "completed_at": "2026-10-08T18:04:00Z"
  },
  "created_at": "2026-10-03T16:20:00Z",
  "updated_at": "2026-10-08T18:04:10.250000Z",
  "badge_issued_at": "2026-10-08T18:04:10Z"
}
```

This example shows a completed course, with `completed_at` inside `status`. The `user_id` and `email_address` fields belong to a `user_actor`, so check `actor.type` first. Access is limited to Claude Enterprise organizations without HIPAA readiness enabled.